A webpage or API response fetched by a Claude Managed Agents (beta) agent may carry embedded instructions that steer the agent's next steps; this is prompt injection. Separately, whatever sits in the cloud sandbox can be sent out: a file, the output of a tool, or a secret or credential. Both are risks to weigh before choosing `unrestricted` as the environment's networking mode, since that mode opens every internet host outside a general safety blocklist.